**How to bring up a `@zoom/rivet` app in the right order**

These steps follow the Rivet SDK 5-Minute Preflight Runbook, part of the partner-built Zoom plugin in Anthropic's `anthropics/knowledge-work-plugins` repository. `@zoom/rivet` is the package used for server-side Node.js Zoom integrations, and it is organized into modules such as Chatbot and Meetings.

**Follow the lifecycle order.**

1. Instantiate each module client with its auth and receiver options.
2. Register webhook listeners before any traffic arrives.
3. Start the client servers and note the port for each module.
4. Expose `/zoom/events` for every active receiver endpoint.
5. Execute API calls through `client.endpoints.*`.

**Check the event wiring.** Event names have to match exactly; `bot_notification` and `interactive_message_fields_editable` are the runbook's two examples. The webhook endpoint for each module should also stay aligned with the Marketplace subscription settings.

**Plan for state and repeats.** A long-lived integration should persist its OAuth tokens and state. Event handlers should be idempotent, meaning that handling the same event twice has the same effect as handling it once, so that retries and duplicates are dealt with safely.

**Run the quick probes.** The runbook lists four short tests. Confirm that the client starts and binds to the expected ports. Confirm that webhook verification succeeds for the subscribed events. For each active module, see one API call and one event callback complete successfully. Where User OAuth applies, walk the install and callback flow from end to end.